Knowing that Claude Opus 5.5 can run at fast speed is not enough to predict how Microsoft Foundry treats a request. Code that sends `speed: "fast"` to a `claude-opus-5-5` deployment gets an error back, because each Foundry deployment rejects speed values that it does not itself support. The fix is to omit `speed` and target a `claude-opus-5-5-fast` deployment, which is how fast mode for this model is reached on Foundry.